# Accepted and rejected practice in anthropic-sdk-python

Several rules in CLAUDE.md, the contributor guide of the Anthropic SDK for Python (GitHub repository anthropics/anthropic-sdk-python), set one practice against another. The table compares them.

| Situation | What the guide asks for | What it rules out |
|---|---|---|
| Exercising SDK code in a test | Going through the public API | `MagicMock` and calls to private methods |
| Getting a client for a test | The `client` and `async_client` fixtures from `tests/conftest.py` | Building a client, unless the test needs specific client arguments |
| Adding a streaming case | The fixture-based tests in `tests/lib/streaming/` | Starting a new test file |
| Committing from a feature branch | Leaving generator-owned files out | Committing `.stats.yml` or other generator-owned files |
| Choosing a pull request's target | The default branch, `main` in the public repository | The `next` branch |

Two of the prohibitions come with a stated reason. Tests that rely on `MagicMock` or private methods go on passing after the wire behaviour, the SDK's actual HTTP requests, has broken. Generator-owned files, which belong to the tool that produces most of the SDK from the OpenAPI spec, conflict with the next codegen push when a feature branch commits them.

The word "fixture" appears in two senses. The shared `client` and `async_client` are pytest fixtures, which point at `TEST_API_BASE_URL` and accept a strict-validation parameter. The streaming tests use recorded responses stored in `fixtures/`, and `tests/lib/streaming/` replays them.